A 400 comes back when a Claude Managed Agents client sends `user.tool_confirmation` for a tool call that was not waiting on one, because only `ask` events can be confirmed. The client can tell the cases apart from the `agent.tool_use` or `agent.mcp_tool_use` event itself. Usually an `evaluation` object there names the policy behind the decision, adding a `reason_code` like `high_risk` or `indeterminate` when the policy is the server-evaluated `auto`. The decision, one of `allow`, `ask` or `deny`, is always present in the `evaluated_permission` field.